`basicConstraints`, `keyUsage` and `subjectKeyIdentifier` are the three extensions set explicitly on the self-signed CA for a manually provisioned MCP tunnel (Claude Platform research preview). Stating them with `-addext` makes the CA satisfy the tunnel's certificate requirements regardless of the distro's `openssl.cnf` defaults. The command needs OpenSSL 1.1.1 or later and yields a 3650-day RSA 2048 CA:

```bash
openssl req -x509 -newkey rsa:2048 -nodes \
  -keyout data/ca.key -out data/ca.crt \
  -days 3650 -subj "/CN=mcp-tunnel-ca" \
  -addext "basicConstraints=critical,CA:TRUE" \
  -addext "keyUsage=critical,keyCertSign,cRLSign" \
  -addext "subjectKeyIdentifier=hash"
```